Matter-close, a skill in the litigation-legal plugin of Anthropic's claude-for-legal repository, treats closing as the consequential act. It tells Claude first to read `## Who's using this` in `~/.claude/plugins/config/claude-for-legal/litigation-legal/CLAUDE.md`. If the role is Non-lawyer, Claude is to warn that closing ends active tracking, may affect any associated legal hold (released separately with `/legal-hold --release` if appropriate), and establishes the final record the company relies on, then ask whether an attorney has reviewed it. The skill forbids writing the close fields or appending the close entry without an explicit yes.